A data engineer named Tomás wants an AI model to clean up a folder of messy export files. The job involves opening and rewriting files, running shell scripts against them, and looking up an unfamiliar file format online. He would rather not have any of this happen on his own workstation.

A session in Claude Managed Agents gives him that separation. A session is one run of an agent, started from the developer's application, and Claude does its work inside an isolated container. In that container Claude has full file system access, bash execution and web search. Tomás's three needs map directly: the file system covers reading and rewriting the exports, bash covers the scripts, and web search covers the format lookup. He defines the agent, configures the sandbox environment, and starts the session from his code.